Someone double-clicks the "Add to Claude" button in a property management firm's staff directory, and the second click produces an error. The same error shows up when a manager adds a leasing agent who joined months ago. The developer suspects a bug in her handler.

Both responses are the defined behavior of the Admin API. For a Claude Enterprise organization, `POST /v1/organizations/invites` returns 400 in two duplicate cases: a pending invite already exists for the email address, or the address already belongs to a member. The error names the existing resource, so the directory can tell the manager whether the person is awaiting acceptance or already in.

The handler should read the error before treating a 400 as a duplicate. On plans with a finite seat pool, the same endpoint also returns 400 when no seat is free.